**Inheriting a customized cluster: read three Helm values before setting up email**

The stock commands for risk detection email on self-hosted Claude Managed Agents assume default Kubernetes object names. On a cluster that someone else installed, open the values file first and look for three settings.

**1. `server.secretName`.** The server gets its SMTP password from the environment variable `CMA_MAIL__PASSWORD`, normally held in the `cma-server-keys` Secret. When `server.secretName` is set, that Secret is the target. Capture the password in a separate command so that it never lands in shell history:

```bash
IFS= read -rs SMTP_PASSWORD
```

Type it, press Enter, and patch the Secret, swapping in your name for `cma-server-keys`:

```bash
[ -n "$SMTP_PASSWORD" ] && printf '{"data":{"CMA_MAIL__PASSWORD":"%s"}}' "$(printf %s "$SMTP_PASSWORD" | base64 | tr -d '\n')" \
 | kubectl -n cma-server patch secret cma-server-keys --type merge --patch-file /dev/stdin
unset SMTP_PASSWORD
```

Keys already in the Secret are preserved, and success prints `patched`. Skip this step, and remove `username` from the `mail` settings, when the SMTP server needs no sign-in.

**2. `server.trustedCA.configMapName`.** A value here means the deployment already has a ConfigMap of trusted certificates. If your own certificate authority issued the SMTP server's certificate, add the authority's certificate to that ConfigMap's `ca.pem`, since other connections can use it. Restart the server afterward.

**3. `earlierNames: true`.** This flag means the deployment uses the earlier object and command names, so names in these commands can differ. With the current names, the test email is sent like this, once per recipient:

```bash
kubectl -n cma-server exec deployment/cma-server -- /usr/local/bin/cma-server check-mail \
  -config /etc/cma-server/config.yaml -to user@example.com
```